A very long signed token, plus a handful of routing labels, must accompany every trace upload that a weather-alert service's collector accepts. The developer needs to know whether Claude can carry all of it.

Those values go in the request headers of an OpenTelemetry destination, the configuration that tells the Claude API which OTLP endpoint receives its spans and how to authenticate. Four limits apply to each destination:

| Limit | Value |
| --- | --- |
| Request headers | 20 |
| One header name | 128 bytes |
| One header value | 4,096 bytes |
| All names and values together | 16,384 bytes |

A 3,000-byte token fits in one value, and a 5,000-byte token doesn't. The combined limit needs its own check: four values of 4,096 bytes use all 16,384 bytes, so adding their names exceeds it even though four headers is far below 20.